**Two memory stores where you expected one**

Suppose `memory_stores/review-notes.yaml` becomes `memory_stores/house-style.yaml` and you apply the project with the `ant` CLI (1.30.0 or later). The Claude API ends up with two memory stores: a fresh one for the new file name, plus the original, which no file describes anymore. `ant apply` sees one file gone and another declared, and it doesn't carry the old resource over to the new name. To archive the leftover store, run `ant apply` again with `--prune`.